After Claude Desktop v18.19841.1 (2026-12-01), Foundry deployments saw two model changes: new sessions without any `inferenceModels` began on Sonnet 5.5, and `opus` pointed to Opus 5.5 rather than Opus 4.6 unless an `inferenceModels` entry set `anthropicFamilyTier` to `opus`. Both applied to third-party (3P) deployments. For an older Code conversation that reports the model as unavailable, the command to type is `/model default`.